Long after a coding session ended, a backend developer notices that the local database server Claude launched during it is still running on the machine. His company runs Claude Code self-hosted environments, in public beta on Team and Enterprise plans, where a runner process on the company's infrastructure executes cloud sessions.

This is expected behavior. When a self-hosted runner stops a session, it sends no signal to a process that is still running after its shell command exited, such as a service that daemonized, meaning it detached into the background. What ends such a process is destroying the container or VM. His operators should therefore run each runner in a fresh container or VM that is destroyed when the runner process exits, using `--capacity 1` and the default `--drain-grace-sec 0` so that the container serves one session.